`enabled_events`, `state`, `created_at` and `updated_at` are fields in the example response of the Claude API's beta operation Get Organization Webhook Endpoint. `enabled_events` is an array of event names that contains `"external_key.failed"`. `state` is `"disabled"`. `created_at` and `updated_at` are timestamps. These are example values for those four fields:

```json
{
  "created_at": "2019-12-27T18:11:19.117Z",
  "enabled_events": [
    "external_key.failed"
  ],
  "state": "disabled",
  "updated_at": "2019-12-27T18:11:19.117Z"
}
```